**What changes between the two runs of a skill test**

When an Agent Skill is tested against no skill, the agent receives an identical prompt both times, along with any input files. In the first case it is also told the skill path and writes to a directory such as `csv-analyzer-workspace/iteration-1/eval-top-months-chart/with_skill/outputs/`. In the second case the skill path is left out of the instructions and the files go to `without_skill/outputs/`. That second execution is the baseline run of the eval.